Choosing which tools a remote Model Context Protocol (MCP) server contributes to a Claude Messages API request happens in the `tools` array, apart from the connection details. With the beta MCP connector, the URL and authentication go in `mcp_servers`, while tool selection and settings go in an MCP toolset. That object needs `"type": "mcp_toolset"` and points at its server by repeating the server's `name` in `mcp_server_name`. In this Python SDK call, both places use `example-mcp`:

```python
client = anthropic.Anthropic()

response = client.beta.messages.create(
    model="claude-opus-5-6",
    max_tokens=1000,
    messages=[{"role": "user", "content": "What tools do you have available?"}],
    mcp_servers=[
        {
            "type": "url",
            "url": "https://example-server.modelcontextprotocol.io/sse",
            "name": "example-mcp",
        }
    ],
    tools=[{"type": "mcp_toolset", "mcp_server_name": "example-mcp"}],
    betas=["mcp-client-2025-11-20"],
)
```